**Q: I'm on Claude Code v2.1.324 on the `stable` channel with a mod that hooks tool calls. I thought v2.1.323 was enough for Code Mode?**

Version 2.1.323 is the general minimum, but your mod raises it. Code Mode is the experimental Claude Code feature in which Claude writes JavaScript that makes several tool calls in one step, and using it with a mod that hooks tool calls requires v2.1.327 or later. Run `claude update`, then check the result with `claude --version`. If you are on the `stable` release channel and the update doesn't reach v2.1.327, switch to the `latest` channel.